Thirteen tools appear under the "Tools" heading of one Claude marketplace listing for working with the Qase Test Management Platform:

```
qase_api
qase_case_upsert
qase_ci_report
qase_defect_upsert
qase_discover_tools
qase_get
qase_project_context
qase_regression_run
qase_result_record
qase_run_upsert
qase_triage_defect
qql_help
qql_search
```

They are given in alphabetical order, running from `qase_api` to `qql_search`, and three of the names end in `_upsert`. The plugin that this set of tools belongs to is called Qase Test Management, and it can be added to Claude from its marketplace page.